Whether to accept lower-confidence sources is the lawyer's decision. For that reason, when Westlaw, CourtListener, Trellis, Descrybe or a firm research platform returns few or no results for an authority cited in a demand letter, Claude is instructed to report the findings and halt; it must ask before drawing on web search or its own model knowledge. The `/demand-received` skill, in the litigation-legal plugin of Anthropic's claude-for-legal repository, calls this rule "No silent supplement."